A paid WeInc plan is required for a site to have its owner's own domain; by default a published site goes live on a weinc.app address. Two kinds of help are available in the chat for someone who wants a personal address. Claude can look up whether a name is still free, and it can attach a domain the person already holds. Both come from the Instant Website by WeInc plugin for Claude.